Ten to fifteen seconds to open, twenty to thirty seconds to explain the value, and ten seconds to make a request: that is how time is divided in a sales call script that the caller is meant to use as guidance and not read out verbatim. The three stages are named Opening, Value Bridge and Ask. They make up the call script format of the compose-outreach skill, which is part of the partner-built Common Room plugin in Anthropic's knowledge-work-plugins repository.